Starting a job on a 3D printer uses up filament, and a print-farm manager gives Claude a tool that does exactly that. A teammate proposes launching tools before Claude's turn has finished.

In the Claude SDK tool runner (beta), that option is `run_tools_eagerly` in Python and `runToolsEagerly` in TypeScript. With it on, a complete tool call can run before the turn stops. The turn may still end with `schema_enforcement_failed`, the stop reason that models later than Claude 5.5 can report in the rare case that output doesn't match your schema. By then the print would already be under way.

Leave the option off for tools with side effects, such as starting a print. The runner normally doesn't execute the calls of a failed turn, and eager running is one of the exceptions to that protection.